**Does Anthropic publish open-source plugins for finance work, and are we expected to use them unchanged?**

Anthropic does publish them, and firms are free to change them. Its guide "The AI investment firm" lists open-source plugins for financial services, covering equity research, financial analysis, private equity, and fund administration. There are also plugins for legal and finance teams and for code modernization. The guide describes each plugin as a starting point that the firm can adapt to its house methods.